**File frame verdicts rest on the frame alone (Inference hooks)**

A file frame verdict is the allow or deny that a Claude Enterprise organization's AI security server returns for an upload under Inference hooks file checks (beta). It should depend only on what that frame holds, so that one file gets one consistent answer however often it arrives. Whether the upload is new or overwrites a stored file is not something the frame reveals. In the overwrite case, `file_name` carries the name of the stored file, while every other field of `file` describes the incoming one.